A university admissions assistant has a table of several thousand applications and wants to show it a screenful at a time. She needs to work out which rows belong on a given screen, including the shorter last one.

The build-dashboard skill in the data plugin of Anthropic's knowledge-work-plugins repository offers this pagination pattern:

```javascript
// Efficient table pagination
function renderTablePage(data, page, pageSize = 50) {
    const start = page * pageSize;
    const end = Math.min(start + pageSize, data.length);
    const pageData = data.slice(start, end);
    // Render only pageData
    // Show pagination controls: "Showing 1-50 of 2,340"
}
```

The page size defaults to 50 rows. `start` is the page number times the page size, so page 0 begins at the first row. `Math.min` keeps `end` from passing `data.length`, which handles the last page. Only the slice from `start` to `end` is rendered, and the controls read in the style "Showing 1-50 of 2,340", with her own total as the final number.